**How Claude signals that it is idle until a result arrives**

With async tools on the Messages API, Claude may finish all its other work while a slow tool is still running. At that point it needs a way to hold off until your application supplies the pending result. It does so by calling a tool that you list in `tools` for this purpose: the wait tool, added on December 9, 2026. This applies to models and platforms that support async tools, and the matching types required the latest SDK version.